# How MCP Servers Are Wired into Claude Managed Agents

Claude Managed Agents (beta) connects to an MCP (Model Context Protocol) server through two separate objects, each with its own job. The agent is a persistent object that holds the model, system prompt and tools, and it declares which MCP servers exist by giving each a name and a URL. The session, which is created from an existing agent, attaches vaults. A vault is a store of credentials, and it holds the credentials for those server URLs.

In the Go SDK, the declaration is the `MCPServers` field of `anthropic.BetaAgentNewParams`, passed to `client.Beta.Agents.New`:

```go
MCPServers: []anthropic.BetaManagedAgentsURLMCPServerParams{{
    Name: "github",
    URL:  "https://api.githubcopilot.com/mcp/",
}},
```

Notice what is absent. The entry carries no token and no secret, because authentication does not belong in the agent's server declaration. Credentials go in a vault.

The second half happens when a session starts. The `VaultIDs` field of `anthropic.BetaSessionNewParams` names the vaults to attach:

```go
session, err := client.Beta.Sessions.New(ctx, anthropic.BetaSessionNewParams{
    Agent:         anthropic.BetaSessionNewParamsAgentUnion{OfString: anthropic.String(agent.ID)},
    EnvironmentID: environment.ID,
    VaultIDs:      []string{vault.ID},
})
if err != nil {
    panic(err)
}
```

Here `agent`, `environment` and `vault` are objects created earlier. Since `VaultIDs` is a slice of strings, one session can attach a single vault or several. To summarize the division: the agent records where an MCP server is, and the session supplies the credentials for it.